After Luis restarted his team's Slack bot on Monday, warehouse supervisors replied under last week's inventory reports and got no response. New mentions worked fine.

Luis built his bot from the Claude Cookbook's Slack data analyst bot, which links each Slack thread to its Claude Managed Agents session in a plain Python dictionary:

```python
thread_sessions: dict[str, str] = {}

# after the session is created
thread_sessions[thread_ts] = session.id
```

The key is the thread's timestamp, `thread_ts`, and the value is the ID of the session made with the beta call `client.beta.sessions.create`. The dictionary begins empty when the bot starts, and the reply handler ignores any thread that isn't in it. That explains the silence in older threads. For conversations to survive bot restarts, Luis has to persist `thread_sessions` to a database. For production, the recipe also advises archiving sessions when their threads go stale.